**The `anthropic.lib.tools.agent_toolset` module (Python)**

`anthropic.lib.tools.agent_toolset` exports the two names that produce a tool list for `client.beta.sessions.events.tool_runner()`, the helper that runs one session's tool calls in self-hosted Claude Managed Agents (beta). `AgentToolContext` is opened with `async with`, and `beta_agent_toolset_20260401` turns it into tools. Here `client` is your SDK client and `work` is the claimed work item:

```python
from anthropic.lib.tools.agent_toolset import (
    AgentToolContext,
    beta_agent_toolset_20260401,
)

async with AgentToolContext(
    workdir="/workspace", client=client, session_id=work.data.id
) as env:
    tools = beta_agent_toolset_20260401(env)
```

Because `workdir` is `/workspace`, each skill lands in `/workspace/skills/<name>/`.